**Editor's notes on a draft post about speeding up Claude Opus 5.5**

The draft covers Anthropic's single-agent tests of a sentence saying that time matters plus an elapsed-time clock such as `[elapsed 252s]`. Five lines need changes.

**"The clock is free savings."** On DRACO, a deep-research benchmark, average cost fell from $1.13 USD to $0.44 USD per task, and the typical task took 47% less time at 60% lower cost. The score also dropped 4.1 points (95% interval 2.9 to 5.2 lower). Call it a tradeoff.

**"Expect 47% with your own tools."** Tool speed determines part of wall-clock time and readers' tools will differ, which is why time is reported as ratios. "Typical" means the median, over tasks, of each task's ratio between two configurations. An Anthropic-internal safety check, absent from customer requests, also lengthened every request and probably inflates the DRACO time savings slightly.

**"HLE questions finish 43% sooner."** On Humanity's Last Exam (HLE), 43% is the fall in average time, alongside 37% in average cost, caused by cutting short a few very long questions. The typical question took 14% less time and cost 9% less.

**"No accuracy loss on HLE."** The Claude Opus 5 judge found no clear change (0.9 points lower, interval 2.5 lower to 0.7 higher). A second grader, Claude Opus 4.6, found 1.9 points lower (interval 0.2 to 3.7 lower). Report both.

**"`low` effort costs about three points."** The 3.4-point loss, for 30% less typical time than `medium`, is HLE only. DRACO lost 13.3 points for 84% less time, and the physics problem set lost 14.0 for 47% less.